The initialization step of the clinical-trial-protocol skill, in Anthropic's anthropics/healthcare GitHub repository, includes error handling for the case where its output file, `waypoints/intervention_metadata.json`, already exists. Claude is told to display the existing intervention information first and then ask:

```
Intervention metadata already exists. Do you want to: (a) Continue with existing intervention, (b) Create new intervention, (c) Update existing metadata?
```

Claude then proceeds according to the option the user picks.